**Q: A teammate wants to strip out our `cache_control` markers, arguing that Claude API message threads make them redundant. Is that right?**

Your teammate is mistaken, so keep the markers. A message thread lets each call after a conversation's first send only its new messages, which reduces what the client uploads. It caches nothing, and the model still reads the whole conversation on every call. Prompt caching is the feature that skips reprocessing of the prompt prefix.

Treat the thread as an addition to caching. When you test it, run one version with caching and the thread, and another with caching and no thread. If caching were on in only one of them, the comparison would mix two effects and could not show what the thread contributed.